**Can I treat the workflow the agent printed as the official record?**

*I asked my Claude Managed Agents agent to print its dynamic workflow and got a neat code block. I assume the platform pulled that from storage, so it's exactly what ran?*

That assumption is mistaken. In Claude Managed Agents (beta), the agent writes the workflow out again from its own context when you ask. What you received is the agent's copy, not a record.

You can check it. Take the phase names in the printed text and compare them with the ones in the `workflow_run.created` event for the same run. That event cuts names to 64 characters, so compare longer names on their first 64 only. If the names don't match, consider the workflow unobtained and rely on the run's events and threads.